A support lead messages the workspace administrator: in the #billing-escalations Slack channel, Claude says it has no way into the ticketing system that was hooked up last week.

In Claude Tag, where people mention `@Claude` in Slack, a connected service is called a connector, and the first check is whether that connector applies to this channel. The administrator goes to `claude.ai/admin-settings/claude-tag`, opens the **Channels** tab under **Claude's access**, and selects the channel. If the channel isn't listed, they select its workspace instead.

The page's **Claude's access** table includes access inherited from wider scopes. Its **Inheritance** column names where each bundle, and each item outside a bundle, comes from. If the ticketing connector is absent, the administrator adds it to the channel, to its workspace, or to a bundle that applies there. The retest belongs in a new thread.